Halfway through a container-image scan, an engineer aborts it. The scanner had already found two outdated packages that the security assistant never passed on, and its developer wonders how to word the closing message without dropping them.

For async tools on the Claude Messages API, which answer a slow call with `status: "running"` and deliver the outcome later, a call ended early gets a `failed` result. Its `content` has three parts in order: what identifies the work, such as the job ID; any output not yet sent; and a fixed closing text.

```json
{
  "type": "tool_result",
  "tool_use_id": "toolu_01",
  "content": "Job 58: 9 of 20 layers scanned, 2 outdated packages found. This tool call was stopped before it finished. Its outcome is unknown.",
  "status": "failed"
}
```

The block only tells Claude that the call is over. The application must still stop the scanner itself.